**We build on Claude Console. Can my script use the Claude Tag API to attach Access bundles and edit Slack channel settings?**

Not from a Claude Console organization. When the Claude Tag API became available in beta on October 23, 2026, it was for Claude Enterprise organizations, and it was explicitly unavailable to Claude Platform (Claude Console) organizations.

For a Claude Enterprise organization, the API does cover those tasks. Its endpoints sit under `/v1/organizations/claude_tag/` and require the `experimental-claude-tag-2026-10-21` beta header. They read and change Claude Tag settings on Slack channels and on Slack workspaces, and they attach Access bundles. They also show which settings apply in a given channel and where each of those settings comes from.